**`--self-test` as the gate before measurement**

`--self-test` is the flag that makes the Python script `drop_block_probe.py` break one conversation deliberately and confirm that the Claude API reports it. It belongs ahead of any count of prefix breaks, meaning history edits that invalidate later `thinking` blocks on models with preserved thinking such as Claude Fable 5.2 or Claude Opus 5.5. Until the API has flagged this known edit, no measurement from the probe should be trusted.